**Q: After moving my Claude API agent to another model, I can't find the between-tool-call notes in the text output anymore. Where might they have gone?**

Look in the thinking blocks. Some Claude models write progress updates, and on those models the notes an agent produces between tool calls come back as thinking blocks. This applies only to models with that behavior, so check Anthropic's thinking documentation, which lists them, to see whether yours is one. It also matters if you planned to cut latency by instructing the agent not to comment between tool calls: read the migration guidance for your target model before testing that instruction, because the notes take this different form there.